In Anthropic's human-resources plugin, the policy-lookup skill defines four of its common policy topics as follows. Remote Work takes in WFH (work-from-home) policy, remote locations, equipment stipend and coworking. Travel takes in booking policy, per diem, expense reporting and approval process. Conduct includes code of conduct, harassment policy and conflicts of interest. Growth includes professional development budget, conference policy and tuition reimbursement.